Memory stores reach a Claude Managed Agents sandbox in one of two ways, depending on the environment type. With `config.type: "cloud"`, the session sees a live FUSE filesystem that Anthropic mounts. With `config.type: "self_hosted"`, the files are a downloaded working copy that is synced. The component doing that download and sync is the Python, TypeScript or Go SDK worker: `EnvironmentWorker`, or its `handle_item()` / `handleItem()` / `HandleItem()` method. Claude Platform on AWS and Claude Models on Google Cloud (Anthropic managed) lack self-hosted memory stores.